Freelancer Dana builds voice guides for several museums and signs in to a different Anthropic organization for each client. One museum's new Google Cloud Storage bucket is ready, and two of its workspaces should store data there.

Enterprise Frontier Safeguards (EFS, in beta) offers two routes for customer-owned storage, which keeps a workspace's Sealed Safety Data in your own bucket. In the Claude Console, select the bucket after it passes its test. With the Admin API, attach it after it's activated. Repeat the step for each workspace.

Dana should first confirm that the Console session, key or token belongs to this museum's organization. After the first save or successful attach, the storage destination (External Storage in the API, Anthropic's record of the bucket) can't be deleted, and no other Anthropic organization can use that bucket for customer-owned storage.